The `extra_` request options of the Anthropic Python SDK are `extra_query`, `extra_body`, and `extra_headers`. They let you explicitly send an extra parameter, including one that isn't documented. Any of them overrides a documented parameter that has the same name. For security reasons, pass only trusted input data to them. The header name and value below are placeholders.

```python
client.messages.with_raw_response.create(
    max_tokens=1024,
    messages=[{"role": "user", "content": "Hello, Claude"}],
    model="claude-opus-5-6",
    extra_headers={"my-header": "My-Custom-Value"},
)
```